A plant manager picks up a printed report left in the conference room and wonders which part of the Claude for Manufacturing plugin made it, so she can ask for a similar one.

The bottom line of the page tells her. Under the plugin's house style, `shared/artifact-style.md`, an artifact (an HTML page produced by a skill) has a footer naming the skill that generated it. The pattern looks like this:

```html
<footer class="page-footer">Generated by <strong>data-consolidate</strong> — Manufacturing</footer>
```

In that example the skill is `data-consolidate`, shown in bold, followed by the word Manufacturing. The style describes the footer as "Quiet, small" and sets it in `--text-xs`, one of the style's CSS custom properties. She will find the name in small type at the foot of the page.